Reading and answering Anthropic's Safety Cases doesn't have to go through requests to `/v1/compliance/review/cases`. Anthropic can also place the cases in a bucket that belongs to the customer's cloud account, where the team reads them and responds. What lands in that bucket is called a Safety Case file. Code written for the beta Safety Cases API (a part of the Compliance API) can keep most of its field names, because the files reuse them, but it has to allow for a few differences in fields, null handling and timestamps.